Haiku 5.5 and Sonnet 5 can each advise the other, and each can advise itself, in the Claude API's advisor tool (beta). As executors, the models that perform the task, Claude Haiku 5.5 and Claude Sonnet 5 also accept Claude Mythos and Fable 5.2, 5.1 and 5, Claude Opus 5.6, 5.5, 5, 4.8 and 4.7, and Claude Sonnet 5.6 and 5.5 as the advisor they consult. Neither executor accepts `claude-opus-4-6` or `claude-sonnet-4-6`.